The `max_tokens: 0` setting, which makes a Claude API request a prompt cache keep-alive, is incompatible with four things. A request is rejected if it sets `thinking.type: "enabled"`, uses structured outputs, forces a tool choice, or includes the top-level `compaction` parameter. The default adaptive thinking on Claude Fable 5.1 and Claude Fable 5.2 does not cause a rejection. For the first three cases, the alternative is the 1-hour cache duration. For the fourth, never replay a compaction-on-demand request as a keep-alive.